If a job in Claude Managed Agents involves reading the content at a URL, the tool to enable is `web_fetch`. If the job involves finding pages by looking for information on the web, the tool to enable is `web_search`. Both are built-in members of the prebuilt toolset `agent_toolset_20260401`, and `enabled: true` should go only on those the job requires.